David Boyle, founder of Audience Strategies, described how his team made the annual "State of Electronic Music" report before it used Claude. The researchers processed dozens of interviews and hundreds of thousands of words by hand. "Our past approach required hundreds of hours of work, making it hard to justify commercially despite the report's importance," Boyle said. He added that the team finished without energy for the advocacy phase after publication, which limited the report's impact.